**I need a smoke test in Python after onboarding a customer to Enterprise Frontier Safeguards on Amazon Bedrock. What does the call look like?**

Install the latest Anthropic Python SDK and its Bedrock package, then use the `AnthropicBedrock` client. This example sends one message to `us.anthropic.claude-fable-5-2`:

```python
from anthropic import AnthropicBedrock

client = AnthropicBedrock(aws_region="us-east-1")

message = client.messages.create(
    model="us.anthropic.claude-fable-5-2",
    max_tokens=128,
    messages=[{"role": "user", "content": "Hello"}],
    user_profile_id="uprof_011CZkZCu8hGbp5mYRQgUmz9",
    extra_headers={"X-Amzn-Bedrock-ProjectIdentifier": "proj_abc123def456"},
)

print(message.content)
```

Replace the `uprof_` value with the end customer's user profile ID and the `proj_` value with the Bedrock project linked to it. Set `aws_region` to the project's Region. Keep the `extra_headers` line: a request without a project can succeed without Enterprise Frontier Safeguards applied.